**Reading the time on a session row**

A finished Claude Code background session shows a time that no longer grows, because its age is frozen at the length of the run. For a session that has not finished, the time counts up from when the session was created. The age sits in the same row as the session's name and current activity. Rows are sorted into groups by state, and pinned sessions, along with those waiting on you, appear first. This full-terminal list is agent view, which is in research preview and starts with `claude agents`.